**When an advisor using Claude for Financial Advisors sees a CAIS citation in a document, does Claude automatically pull up the page it came from?**

No. In Anthropic's Claude for Financial Advisors plugin, showing a cited page is a separate step that happens when the advisor asks to see the source of something a document cites to CAIS. The rules for that step are in `providers/cais/cited-pages.md`, titled "Showing a page CAISey cited." An ordinary read of CAIS never shows the cited page. It carries each citation and the session link (the link to the CAISey thread the citation came from) into what it returns, and the finished document carries both.